**Why a `.claude/` change still needs two people**

With the starter policy enforced, a pull request that edits a file under a `.claude/` directory needs two people even after Claude's review passes. Editing the policy file `.claude/approvals.yml` counts as such a change. The file matches `**`, whose rule would accept one person on a passing review, and also `**/.claude/**`, whose rule demands two. The stricter result wins, because Claude Approvals resolves overlapping rules by choosing the strictest verdict that applies.